Four picture sizes are listed for video received through Zoom RTMS: 480p, 720p, 1080p and 1440p, labelled SD, HD, FHD and QHD. An app chooses among them by position, so 480p is 1, 720p is 2, 1080p is 3 and 1440p is 4. The RTMS SDK quickstart in the partner-built Zoom plugin (anthropics/knowledge-work-plugins) gives these as the options of the `resolution` parameter, passed to `client.setVideoParams` in the `@zoom/rtms` SDK.

```javascript
client.setVideoParams({ contentType: 3, codec: 7, resolution: 3, fps: 25, dataOpt: 3 }); // FHD (1080p)
```